**Connecting developers to a gateway without managed settings**

Not every organization has a way to push managed settings to developer machines. In that case the administrator of an LLM gateway for Claude Code sends each developer four things to configure on their own: the gateway URL, a personal credential, the name of the variable that takes the credential, and whichever conditional variables apply, with values. The variable name depends on how the gateway authenticates. A gateway that expects a bearer token calls for `ANTHROPIC_AUTH_TOKEN`, while one that reads the `x-api-key` header calls for `ANTHROPIC_API_KEY`.